The hosts and settings of a Claude Tag credential may no longer be what they were, since another person might have edited them. A credential's secret is added to Claude's requests to the hosts that it lists, so confirm those hosts and settings before a rotation puts a new secret in place. In the Claude Tag API (beta, Claude Enterprise plan), the request for this check returns the credential without its secret and is `GET https://api.anthropic.com/v1/organizations/claude_tag/bundles/{bundle_id}/credentials/{id}`.